A timeline of agent activity assembled from Claude Managed Agents webhooks will show retried events too late if it takes its times from the request headers. The header time marks when Anthropic attempted that particular delivery, and it is renewed for each retry so that the SDK's five-minute freshness check still accepts the request. That header is `webhook-timestamp`. The time at which the state change itself took place travels in the JSON body, in the top-level field `created_at`.